An answer that reads as complete yet carries `truncated: true` may simply have lost its citation metadata. That happens when a Claude Enterprise organization retrieves, via the Claude Compliance API, a session from a user's machine in which the reply drew on web search results. Those results are omitted too, and their tool result block is likewise flagged as truncated. Non-text output from the code execution tool is swapped for a placeholder. What remains readable is the search query or the code, in the tool call's `input`.